Always-on adaptive thinking is a trait shared by the three Claude models suited to complex tasks where intelligence matters most, the situation for a capability-first start. The ID `claude-opus-5-6` identifies Claude Opus 5.6, and `claude-fable-5-2` identifies Claude Fable 5.2. The third ID, `claude-mythos-5-2`, belongs to Claude Mythos 5.2, which an organization can use only if it has been verified through one of Anthropic's verification programs.